A two-person startup is choosing a language for the rewrite of its customs-form helper, which asks Claude to describe parcel contents. One founder favors Rust and the other C#, and both insist that model calls be visible in their monitoring afterward.

That requirement doesn't decide the argument. OpenTelemetry tracing, in which the Anthropic SDK emits a span (a record of one operation) for each request it sends, can be set up in eight languages: Python, TypeScript, C#, Go, Java, PHP, Ruby and Rust.

Whichever one wins, the first step is to install the Anthropic SDK or upgrade it to the latest version. For the two candidates:

```bash
# C#
dotnet add package Anthropic

# Rust
cargo add anthropic --features opentelemetry-0_33
```

If the application doesn't use the OpenTelemetry SDK yet, that is installed next, with a console exporter for printing spans.